**Q: Installed Claude Code from the Linux package repo a while back and the version hasn't moved. Shouldn't it update itself?**

Not with this install method. When Claude Code comes from its apt, dnf, or apk repository, it does not auto-update through Claude Code. New versions arrive through your regular system upgrade workflow, so run the command for your distribution.

Debian or Ubuntu (apt):

```bash
sudo apt update && sudo apt upgrade claude-code
```

Fedora or RHEL (dnf):

```bash
sudo dnf upgrade claude-code
```

Alpine Linux (apk):

```sh
apk update && apk upgrade claude-code
```

The version you receive depends on the repository you configured: `stable` is typically about one week old, while `latest` serves every release as it ships.